Apple and Walmart both appear among the common fiscal year patterns in the earnings-analysis skill's workflow in anthropics/financial-services. According to that workflow, Apple has a September fiscal year-end, with Q1=Oct-Dec, Q2=Jan-Mar, Q3=Apr-Jun and Q4=Jul-Sep. Walmart is listed with a January fiscal year-end, with Q1=Feb-Apr, Q2=May-Jul, Q3=Aug-Oct and Q4=Nov-Jan.